# Decision Guide: Does This Claude Cowork Task Need Claude Desktop?

A Claude Cowork task running in the cloud can be steered from the web or a phone, but anything on your own computer is reached through the Claude Desktop app. Ask these questions before walking away from the machine.

**Will Claude read or write files on your computer?** Leave Claude Desktop open. A cloud session reaches local files only while the app is open, only in folders you have connected, and only with the permissions you already set.

**Does the task rely on a local connector, or on a plugin that uses one?** The desktop app must be open for those as well.

**Does it involve browsing?** The answer depends on the browser. The built-in browser needs Claude Desktop open, while Claude in Chrome can work with the app closed.

**Will Claude click, type, and navigate your screen?** That is computer use. Like local file access and the built-in browser, it works from web and mobile only by going through an open Claude Desktop.

**Will you use an artifact?** Check when it was created. Live artifacts, the older kind created before August 19, 2026, work on desktop only. Artifacts created on August 19, 2026 or later work on desktop, web, and mobile.

**None of these apply?** You can close the laptop, since cloud tasks that have been started can keep running. If Claude Desktop is closed partway through a task, the task continues but can't reach your local files.